Staff in a bakery chain's busy chat channel complain that Claude joins conversations uninvited. Claude Tag's `reply_mode` setting governs how Claude takes part in a Slack channel. Under `automatic`, Claude reads along, joins in when it can help, and pauses by itself in quiet or busy channels. Under `mention_only`, it replies only when @-mentioned, which suits the bakery. `always_awake` resembles `automatic` without the self-initiated pauses, and is available where enabled for the channel. `thread` gives each new top-level message a threaded reply; it must be enabled for the channel, and Claude must already have been used there. The body for the beta Claude API request `POST /v1/organizations/claude_tag/slack_channels`:

```json
{
  "slack": {"channel_id": "C0456EFGH", "workspace_id": "T0123ABCD"},
  "settings": {"reply_mode": {"type": "mention_only"}}
}
```